A Zoom integration should ask for no more OAuth scopes (token permissions such as `meeting:read`) than it needs, and its backend should log every authorization decision that it makes. The first habit is called the principle of least privilege and the second is called audit logging. Both recommendations come from `authorization-patterns.md`, a reference file in the partner-built Zoom plugin for Claude, kept in the `anthropics/knowledge-work-plugins` repository on GitHub.